Import lines deserve their own pass when a project upgrades the `anthropic` Python SDK from 0.x to 1.x, because several exports were renamed or removed. For common words, the origin of the import matters: `Transport` and `ProxiesTypes` are relevant when they come from `anthropic`, while `ProxiesDict` and `AsyncTransport` are relevant when they come from `anthropic._types`. The search also includes `READ_MAX_BYTES` and `BetaBase64PDFBlockParam`.